**Q: My `assignUserToBreakoutRoom` call in the Zoom Web SDK fails with "not host" in the message. That means breakout rooms are switched off for the meeting, correct?**

No, that one concerns roles. The example error handler in the breakout-rooms reference of the Zoom plugin for Claude (anthropics/knowledge-work-plugins) treats an `assignUserToBreakoutRoom` error whose `errorMessage` contains "not host" as meaning that only the host or co-host can assign participants. The "not enabled" reading applies to a different failure: a `createBreakoutRoom` error containing "not support".

```javascript
function handleBreakoutError(error) {
  switch (error.method) {
    case 'createBreakoutRoom':
      if (error.errorMessage.includes('not support')) {
        alert('Breakout rooms not enabled for this meeting');
      }
      break;
    case 'assignUserToBreakoutRoom':
      if (error.errorMessage.includes('not host')) {
        alert('Only host/co-host can assign participants');
      }
      break;
  }
}
```